# The escalation-flagger skill

The escalation-flagger skill belongs to the commercial-legal plugin, titled Commercial Counsel Plugin, in Anthropic's GitHub repository anthropics/claude-for-legal. It answers a routine question in a contracts team: who has to approve this issue, and what should the request say? The skill works from the team's escalation matrix, the written table of who may approve what. It routes the issue to the right approver and drafts the request, so that the lawyer isn't writing "hey do you have a sec" messages at 5pm.

A user runs it as `/commercial-legal:escalation-flagger` and either describes the issue or points to a review memo:

```
/commercial-legal:escalation-flagger
Reference: acme-review-memo.md
Issue: §8.2 indemnity carveouts
```

The skill is meant for requests like "who needs to approve this", "escalate this", "does this need GC sign-off" and "route this for approval". It also applies when another skill finds an issue that exceeds the reviewer's authority.

Its instructions give Claude five steps:

1. Load the Escalation section of the practice profile, the `CLAUDE.md` file that records how the team works.
2. Characterize the issue.
3. Match the issue to the matrix and name the approver.
4. Draft the ask.
5. Do not send it.

At the third step, the approver must be a specific person or role; a vague label such as "legal leadership" is not acceptable. The draft from the fourth step sets out what the contract says, what the team's playbook says, the options with a recommendation, and the date by which a decision is needed. The last step leaves delivery with a person: Claude drafts the message and shows it, and the lawyer sends it.